After a customer's reorganization, an account manager needs two small fixes in the CRM: connect a new contact to a deal without any special label, and cut every tie between that deal and a contact who left. HubSpot's v4 associations API has an endpoint for each, as listed in the API reference of the HubSpot plugin in anthropics/claude-tag-plugins.

The plain link uses the default association type, which is the unlabeled one. The word `default` goes in the path, and the request has no body:

```
PUT /crm/v4/objects/{from}/{fromId}/associations/default/{to}/{toId}
```

The removal uses `DELETE` on the path for the pair:

```
DELETE /crm/v4/objects/{from}/{fromId}/associations/{to}/{toId}
```

That `DELETE` removes all associations between the two records, not one selected type. It suits the departed contact, since the manager wants nothing left between the two records.